**`OTEL_EXPORTER_OTLP_METRICS_ENDPOINT` and the URL checks for direct export**

`OTEL_EXPORTER_OTLP_METRICS_ENDPOINT` is a per-signal endpoint variable, and Claude Code uses it exactly as written, so in a Claude apps gateway managed policy it needs the full path. Any direct-export URL must use `https://`, or `http://` to a loopback address, resolve to a path ending in `/v1/<signal>` without a query or fragment, and not be the gateway's own host. Otherwise that signal remains on the gateway relay. Direct export needs Claude Code v2.1.265 or later on developer machines.

```yaml
env:
  OTEL_EXPORTER_OTLP_METRICS_ENDPOINT: https://otel-collector.example.com:4318/v1/metrics
```